# How the egress allowlist reaches Code sessions in Claude Desktop on 3P

Claude Desktop on third-party (3P) has an egress allowlist, the configuration key `allowedEgressHosts`, in which an administrator names hosts. In Code sessions, the list is passed to Claude Code's own Web Fetch tool and shell sandbox as managed settings. The exception is an organization that deploys Claude Code managed settings separately, because those settings can take precedence. The list has a different effect on each kind of network activity.

**Web Fetch treats the list as a set of permissions.** Web Fetch is the tool that retrieves the contents of a URL. Every listed host turns into a Claude Code `WebFetch` allow rule, unless the entry is for Web Fetch alone. A host that is missing from the list is not blocked by the key. In Auto mode, the default for new Code sessions, and in bypass permissions mode, Claude Code fetches from such a host without asking the user first.

**Sandboxed shell commands treat the list as a boundary.** A command running in Claude Code's sandbox can reach the listed hosts and nothing else, and an empty list leaves it with no host at all. This boundary depends on the sandbox running. On Windows, and on Linux machines that lack Claude Code's sandbox dependencies, shell commands are unsandboxed and can reach any host that the network allows.

**Some components are outside the sandbox.** Hooks that run a command, local (stdio) MCP servers, and Claude Code mods don't run in Claude Code's sandbox. They can reach any host that the network allows, whatever `allowedEgressHosts` holds.